Before a colleague adds a newsletter tool to Claude, the IT administrator at a dental group wants to note which outside address it talks to. The colleague has chosen Email Marketing for GoHighLevel, a MakeBox plugin in the Claude marketplace on claude.com. The answer sits under "What's included" on the plugin's listing. The plugin includes a connector named Makebox Ghl, the component that links to an outside service, and the listing says it connects to this address:

```
mcp.makebox.ai
```

Makebox Ghl appears first in that list of contents, ahead of the plugin's seven skills for tasks such as writing, scheduling and checking email campaigns. The administrator can therefore record Makebox Ghl as the connector's name and mcp.makebox.ai as the host it connects to.